**Making a silent cross-account drop visible**

Claude Sonnet 5.5 reasoning can vanish from a successful request with no notice when an unlinked account replays `thinking` blocks that another account produced. Sending the beta header exposes it: the Claude API and Google Cloud Vertex AI then report a `thinking_dropped` entry for the block.

```
{"type": "thinking_dropped", "reason": "organization_binding_mismatch", "path": ...}
```

The reason value that marks the account as the cause is `organization_binding_mismatch`.